**Tool results on Claude Opus 5.6: two things to handle next**

Tool results are followed by two Claude Opus 5.6 behaviors that Messages API code should allow for.

* **System messages:** Text such as a decision or a handoff note might be ignored when it sits in a system message right after tool results. Start that message with a line that introduces the text.
* **No `text` block:** When the model has answered through a tool, for example one that messages the user, its response to the tool result might lack a `text` block. Confirm that the block is there before reading it.